A music teacher's nephew, Joaquín, is writing a small app to capture lessons held on Zoom. He wants left and right sound channels, and he had planned to receive the audio uncompressed. He needs to check whether those two wishes go together.

They don't. Zoom RTMS, the protocol that sends meeting media to a client, sets the number of channels with the `AUDIO_CHANNEL` enum, which has two values: 1 is `MONO`, the default, and 2 is `STEREO`. The RTMS data types reference in the Zoom plugin for Claude (anthropics/knowledge-work-plugins) marks stereo with the note "Only with OPUS codec!"

`OPUS` is a compressed audio codec, value 4 in the `MEDIA_PAYLOAD_TYPE` enum. To get two channels, Joaquín pairs `AUDIO_CHANNEL` 2 with payload type 4. If he keeps the uncompressed `L16` codec, value 1, he stays with mono.